A label in the Claude Console sidebar tells you which instructions to follow for customer-managed encryption keys (CMEK) backed by AWS KMS. If you don't see **Account managed by AWS** there, use the guide "Set up CMEK with AWS KMS." If you do see it, the work is to make a KMS key in your AWS account and attach that key to one of your workspaces, following "Set up CMEK on Claude Platform on AWS."